Capping a repeated-prompt loop at 20 rounds, or ending it on a phrase such as "TESTS COMPLETE", is done with options given when the loop is launched in the current Claude Code session:

```
/ralph-loop "Refactor the cache layer" --max-iterations 20
/ralph-loop "Add tests" --completion-promise "TESTS COMPLETE"
```

The first line uses `--max-iterations <n>` for an automatic stop after a maximum count. The second uses `--completion-promise <text>` to name the phrase that signals completion. Both options belong to `/ralph-loop <PROMPT> [OPTIONS]`, the start command of the Ralph Loop plugin.